Oskar maintains a shared HTTP wrapper that all of his bank's internal tools use. A colleague wants to add a call that fetches the people in an access group of their Claude organization, and Oskar must decide whether the wrapper should demand a version header for it and which value to suggest.

For the Claude API's List RBAC Group Members endpoint, the `anthropic-version` header is an optional string. Oskar therefore makes it an optional argument in his wrapper and suggests `2026-10-21`, the value in Anthropic's example request:

```bash
curl https://api.anthropic.com/v1/organizations/rbac_groups/$RBAC_GROUP_ID/members \
    -H 'anthropic-version: 2026-10-21' \
    -H "Authorization: Bearer $ANTHROPIC_API_KEY"
```

The endpoint lists the members of an RBAC (role-based access control) Group. It is one of the beta organization endpoints, and the RBAC Groups API that contains it is open to Claude Enterprise organizations only.